**Roles and Sides in the litigation-legal Setup Interview: A Comparison**

The `cold-start-interview` skill, part of the litigation-legal plugin in the repository anthropics/claude-for-legal, does not give every lawyer the same questions. Its first stage, Part 0, checks role, side and integrations, and the interview then follows only the sections that fit the selected role.

Role determines how the practice profile, the CLAUDE.md file the skill writes, is structured.

| Role | What the path covers |
|---|---|
| In-house | A portfolio of matters, outside counsel oversight, reserve methodology, board/audit reporting |
| Firm associate | Case work: matter context, case theory and pivot fact, a seed brief in house style, eDiscovery/privilege-log setup |
| Solo | Caseload, contingency or retainer economics, client expectations, SOL (statute of limitations) tracking, then the case-theory and brief-style sections |

The solo row is a dedicated path and not a shortened version of the in-house one. Claude is instructed not to run the in-house path for solo users, because reserves, ASC 450 and board-memo framing are the wrong frame for a solo practice.

Side works on a different axis and chooses the vocabulary used for calibration.

| Side | Calibration vocabulary |
|---|---|
| Plaintiff | Asserting, case value, contingency, SOL cliff |
| Defense | Responding, exposure, reserves where applicable, insurance tender |
| Both/varies | A default is captured, and per-matter skills may re-ask |

A user can answer plaintiff, defense, both, or varies by matter. The last two answers share one treatment: the profile holds a default, and the question can come up again when a specific matter is being handled.